`/analyze` and `/explore-data` are two of the slash commands in the Data plugin for Claude. The first, `/analyze`, is for ad-hoc data questions, meaning one-off questions asked as they come up. The second, `/explore-data`, profiles a dataset: it describes the dataset's shape and its quality. Both appear in the plugin's listing in the Claude plugin marketplace.